**Q: I'm new to entity management. We have employees in several states. Can the claude-for-legal entity-compliance skill tell me where we have to foreign qualify?**

A: It raises the question but does not answer it. The health audit (`--audit`) of this skill, in Anthropic's corporate-legal plugin, works from the entity table in the practice profile, `~/.claude/plugins/config/claude-for-legal/corporate-legal/CLAUDE.md`. It lists states in the company's operational footprint, meaning offices and employees, where entities are not tracked as foreign qualified.

Under the skill's instructions, Claude can flag the question but cannot determine operational presence independently, so the attorney must confirm it. The skill also does not determine whether foreign qualification is required in a given state, because that analysis depends on facts about business activity that the attorney has to confirm.